**Risk detection** is the console page where you enable agent reviews in self-hosted Claude Managed Agents. The procedure has three steps:

1. Select **Risk detection** and click **Turn on risk detection**.
2. Clear the checkbox of each agent that should be left out.
3. Click **Turn on for all agents**.

The third step launches the first check right away. That check sends the content of recent sessions to your inference provider, and the calls are billed to you.